**Q: I'm writing our internal runbook and put "the admin always picks the OAuth scope when creating a federation rule." Accurate?**

Drop the word "always." In Workload Identity Federation for the Claude API, a federation rule sets the OAuth `scope` granted on the tokens it mints, and the default is `workspace:developer`, which gives the same access as a workspace API key. Some products, however, lock the scope when you create the rule from their flow.

MCP tunnels is one example: its create-tunnel modal produces rules scoped to `workspace:manage_tunnels`. A safer runbook line would tell readers to note where a rule was created and to check its `scope` value, because a rule from a product flow may carry that product's fixed scope.